**Q: I put my number into the Claude signup screen a couple of minutes ago and I'm still staring at an empty inbox. How long should I wait before doing something?**

Give it up to five minutes, because the verification code for a new Claude account may take a few minutes to arrive by text. Once more than five minutes have gone by with nothing, click "Try again." That resets the modal (the verification dialog) so you can enter your phone number again. Check the digits as you retype them to be sure the number is correct. If the code still doesn't come after that, you'll need to try a different phone number.